**`user.message` versus a budget change for paused runs**

`user.message` is the event that resumes a dynamic workflow run your interrupt paused in Claude Managed Agents (beta): send one that asks the agent to resume its runs. It is a different remedy from the one for a budget pause, where raising or removing the session budget resumes the runs. Don't rely on a budget change for interrupted runs. While the session is `idle` with `budget_reached`, a `user.message` returns 400, so fix the budget first.